**The life of a pull request under a Claude Code GitHub routine**

Webhook routines, part of the routines research preview that Anthropic launched in Claude Code on April 14, 2026, are automations that kick off automatically in response to events. GitHub is the first event source. The sequence below follows one pull request (PR).

**Before any PR exists.** A developer subscribes a routine to GitHub repository events and sets filters. Anthropic's example prompt is:

```
Please flag PRs that touch the /auth-provider module. Any changes to this module need to be summarized and posted to #auth-changes.
```

**A PR matches the filters.** Claude creates a new session and runs the routine. This happens for every matching PR, with one session per PR.

**The PR is opened.** One pattern Anthropic reported among early users, bespoke code review, acts at this point. The routine runs the team's own checklist across security and performance and leaves inline comments before a human reviewer looks.

**Activity continues.** Updates from the PR keep flowing into the same session, so Claude can address follow-ups such as comments and CI failures.

**The PR is merged.** A second reported pattern, library port, is triggered here. Every PR merged to a Python SDK starts a routine that ports the change to the parallel Go SDK and opens a matching PR.

**Beyond GitHub.** Anthropic stated at launch that it planned to expand webhook-based routines to trigger from more event sources in the future.